Picking a newer or older model will not move an application out of beta for agent event notifications. A session on `claude-opus-4-5-20251101` and a session on `claude-mythos-5-2` both rely on a feature whose status does not vary with the model chosen. That feature is webhooks in Claude Managed Agents, which is in beta on every model and requires the beta header `managed-agents-2026-04-01`.